# Three Java mistakes with Claude structured outputs, and their fixes

These entries concern JSON outputs in the Claude Java SDK, where a class passed to `outputConfig()` defines the JSON schema that Claude's reply follows.

## The SDK refuses the schema class

*Cause:* The class carries a constraint that the API does not support. The Java SDK derives a JSON schema from the class and checks it locally. It does not transform the schema to make it fit; it rejects the unsupported constraint.

*Fix:* Take the constraint off the class. Plain public fields are enough:

```java
static class ContactInfo {
    public String name;
    public String email;
    public String plan_interest;
    public boolean demo_requested;
}
```

## The schema class is a non-static inner class

*Cause:* The class was nested inside another class without a modifier.

*Fix:* Add `static`, as above, or move the class to the top level. Schema classes should be declared in one of those two ways.

## The code uses untyped parameters and cannot find the object

*Cause:* After `outputConfig(ContactInfo.class)`, the builder produces `StructuredMessageCreateParams<ContactInfo>`, and `create` returns `StructuredMessage<ContactInfo>`. The parsed object is reached through the response's content blocks.

*Fix:* Declare both generic types, then stream the blocks, keep the text blocks, take the first and call `.text()`:

```java
AnthropicClient client = AnthropicOkHttpClient.fromEnv();

StructuredMessageCreateParams<ContactInfo> params = MessageCreateParams.builder()
    .model(Model.CLAUDE_OPUS_5_6)
    .maxTokens(1024)
    .addUserMessage("Extract the contact: Ana Ruiz (ana@example.com) wants a Team plan demo.")
    .outputConfig(ContactInfo.class)
    .build();

StructuredMessage<ContactInfo> response = client.messages().create(params);
ContactInfo contact = response.content().stream()
    .flatMap(block -> block.text().stream())
    .findFirst().orElseThrow().text();
```

The final `.text()` returns a `ContactInfo` rather than a string, so `contact.plan_interest` can be read directly.